Zero data retention eligibility extends to progress updates, the short notes that Claude writes between tool calls and that the Messages API shows through a beta display setting. The applicable endpoint is `/v1/messages` with `thinking`. The eligibility comes with one condition: restrictions apply to Covered Models.